**Incident review: the terminal was closed, but `ant` still ran as an admin**

*What happened.* An organization admin on Claude Platform opened a terminal, unset `ANTHROPIC_API_KEY`, ran `ant auth login --profile admin --admin` to sign in with the `org:admin` scope, and exported the token to `ANTHROPIC_AUTH_TOKEN`. After the work, he closed that terminal. In a second terminal, `ant profile list` showed the asterisk on `admin`.

*Why.* The `ant` CLI stores sign-ins under profiles, and any command that names no profile uses the active one. The active profile is `default` until another takes over. A sign-in that names a profile, through `--profile` or the `ANTHROPIC_PROFILE` variable, makes that profile active, and other shells use it as well. Clients in those shells that rely on the active profile, such as `ant` itself, could therefore run as an admin.

*What closing the terminal did undo.* The `unset` and `export` commands affect only their own shell, so closing it reversed those two changes. Had he kept the shell open, he would have unset `ANTHROPIC_AUTH_TOKEN` and restored `ANTHROPIC_API_KEY` if he used one. The active profile needs its own step.

*Fix.* He had been on `default` before, so he ran:

```bash
ant profile activate default
ant auth logout --profile admin
```

The first line switches back. The `admin` profile still holds its credential on disk after that, and he did not need it for a later session, so the second line revoked its tokens on the server and deleted the credential.

*If `admin` had been his only profile,* there would have been nothing to switch to. The command for that case is `ant auth logout --all`, which revokes the tokens on the server and removes every profile and credential.